Reaching individual events from the beta streaming tool runner in the Anthropic Go SDK, which executes Claude's tool calls for the developer, takes one range loop inside another. Both loops supply an `err`, so both need a check. The inner loop is `for event, err := range events`, and its `events` come from the outer loop over `runner.AllStreaming(ctx)`.

```go
runner := client.Beta.Messages.NewToolRunnerStreaming(tools, anthropic.BetaToolRunnerParams{BetaMessageNewParams: params, MaxIterations: 5})
for events, err := range runner.AllStreaming(ctx) {
    if err != nil {
        log.Fatal(err)
    }
    for event, err := range events {
        if err != nil {
            log.Fatal(err)
        }
        fmt.Print(event.Delta.Text)
    }
}
```